**Q: As far as I know, every local server in Claude Desktop's `managedMcpServers` needs a top-level `command`. So there's no way to ship a Mac-only MCP server?**

That requirement was relaxed in Claude Desktop v5.1231.0 (2026-11-10). A local entry in `managedMcpServers` can omit its own `command` when `platformOverrides`, the per-operating-system values for `win32`, `darwin` and `linux`, gives a `command` for at least one system. The server then runs only on the systems that have one, so a `command` under `darwin` alone gives you a Mac-only server.

Older versions drop any entry that has no `command` of its own. Either update all devices before you rely on this, or give the entry its own `command`, in which case the server runs on every system.